Moving a server's settings out of his Claude Code plugin's manifest and into a separate file, a freelance developer called Idris is unsure whether the outer wrapper should come along.

The plugin-dev mcp-integration skill's examples show two shapes for a Model Context Protocol (MCP) server entry. In `.mcp.json`, server names are the top-level keys, each holding settings such as `command`, `args` and `env`:

```json
{
  "database-tools": {
    "command": "${CLAUDE_PLUGIN_ROOT}/servers/db-server",
    "args": ["--config", "${CLAUDE_PLUGIN_ROOT}/config.json"],
    "env": {
      "DB_URL": "${DB_URL}"
    }
  }
}
```

In `plugin.json`, the entry is nested under `mcpServers`, beside the plugin's `name` and `version`:

```json
{
  "name": "my-plugin",
  "version": "1.0.0",
  "mcpServers": {
    "plugin-api": {
      "command": "${CLAUDE_PLUGIN_ROOT}/servers/api-server",
      "args": ["--port", "8080"]
    }
  }
}
```

Following these examples, Idris drops the `mcpServers` wrapper and places his server's name at the top level of `.mcp.json`.